**Inputs and outputs of the Terraform data source `anthropic_beta_bedrock_agents`, compared**

In Anthropic's public beta Terraform provider, `anthropic_beta_bedrock_agents` lists agents. Its schema has two sides: arguments that you write in the configuration, and read-only attributes that come back on each entry of the `items` list. Several names look alike across the two sides but do different jobs.

| Name | Side | Type | Meaning |
|---|---|---|---|
| `created_at_gte` | Argument | String | Returns agents created at or after this time, inclusive |
| `created_at_lte` | Argument | String | Returns agents created at or before this time, inclusive |
| `created_at` | Attribute | String | When version 1 of the agent was created |
| `updated_at` | Attribute | String | When the version shown was written |
| `archived_at` | Attribute | String | When the agent was archived, or null if it is not archived |

The two arguments select agents by creation time, while the three attributes report times back. Of those attributes, `created_at` is identical on every version of an agent, whereas `updated_at` belongs to the particular version that the entry shows.

Besides the timestamps, an entry carries five more read-only attributes: `id`, the unique identifier of the agent; `name`, its human-readable name; and `model`, `resource_arn` and `version`.

One argument concerns the request header. `betas` is an optional list of strings whose values are sent in the `anthropic-beta` header. They are added to `managed-agents-2026-04-01`, which the data source always sends, and to whatever the provider's own `betas` setting contains.